Scanning the department's master list of disputes, a staff attorney spots a wrong value in one row. She wonders whether she may open the file and fix it by hand, or whether only the software is supposed to touch it.

In the Litigation Counsel Plugin (`litigation-legal` in the anthropics/claude-for-legal GitHub repository), that list is `matters/_log.yaml`, the ledger with one row per matter. Three commands write to it: `/matter-intake`, `/matter-update` and `/matter-close`.

Direct editing is also allowed, on one condition: the change should be reflected in that matter's `history.md`, the append-only event log in the matter's own folder. So she makes two edits. First she fixes the row in `_log.yaml`. Then she opens `history.md` in the folder named with the matter's slug and adds a new entry recording the change, leaving earlier entries as they are.